The `user_profile_id` parameter in Claude Platform OAuth (beta) points to a record that represents one of your customers. That record sits in your Claude organization rather than the customer's, and it is called a user profile. If the ID doesn't belong to an active profile in your organization, the pushed authorization request and token endpoints return `invalid_request`.